**Searching for comparable deals and keeping them separate**

To find deals comparable to a company's situation, Claude is told to search by the narrow industry that the first, profile query returned. A search such as "cloud observability software M&A transactions" is the model to follow, and a broad one such as "technology M&A" is the one to avoid. Because the results are appended to the same file as the company's own transactions, `/tmp/tear-sheet/ma-activity.csv`, they carry the tag `type=precedent`. These steps make up Query 5, which applies when data permits, in the IB/M&A reference of the tear-sheet skill from S&P Global's partner-built plugin.